An event showing that Anthropic personnel accessed your data can appear in the Activity Feed as late as 2 business days after the access took place, so a very recent access may not be listed yet. These events come from Access Transparency, a record offered through the Compliance API and limited to what the feature covers. When you first turn it on, allow up to 2 hours before it starts recording. Teams setting up Enterprise Frontier Safeguards (in beta) should plan their checks with both intervals in mind.